**Firmness and voice in invoice-chase reminders**

Anthropic's Small Business plugin, kept in the GitHub repository anthropics/knowledge-work-plugins, includes a skill called invoice-chase that has Claude draft payment reminders to customers with outstanding invoices. Those reminders go out under the business owner's name. For that reason the skill tells Claude to read the plugin's shared voice profile before drafting.

The skill treats a reminder as the product of two separate inputs and says that both matter. The first is a file named `tone-matching.md`, which decides how firm the message is. Firmness comes from the customer's payment history: good payers get gentle reminders, and repeat-late payers get firm ones. The second input is the voice profile, which decides how the message sounds.

Because the two inputs answer different questions, a draft can succeed on one and fail on the other. A reminder to a repeat-late customer may be exactly as firm as that customer's history calls for and still read like something the owner would never write. According to the skill, such a reminder still gets rewritten by hand, and it names that hand-rewriting as "the outcome the skill exists to prevent."

The skill can draw invoices from many accounts-receivable (AR) systems, meaning the ledgers and payment processors that show what customers owe, among them QuickBooks, Xero, MYOB and Stripe. Its reference file `v2_sources.md` states that bringing more of these into scope leaves the payment scoring unchanged, so the gentle and firm treatments are assigned on the same basis as before.